Suppose a developer has Claude Messages API calls that include images, define tools or rely on caching, and wants to run them in bulk asynchronously. Those capabilities do not have to be removed first. Vision, tools and caching all carry over, as do most other Messages API features, when the requests are submitted through the Message Batches API (`POST /v1/messages/batches`).